**Questions and answers on the Contentful Remote MCP App**

**What does the app do?**
The Claude marketplace listing for the Contentful MCP plugin says that the Contentful Remote MCP App opens Contentful spaces to AI agents, enabling those agents to carry out content management operations.

**Who changes the tool permissions, and is code needed?**
Space administrators change them, and no code is needed. The app's Admin Dashboard is a UI built for this purpose, in which administrators review and update the permissions for tools, the named operations that the plugin offers.

**Do the tools reach beyond individual pieces of content?**
Yes. The listing includes tools named for environments, locales and tags. For environments there are `create_environment` and `delete_environment`. For locales there are `create_locale` and `delete_locale`. For tags there is `create_tag`.

**Which listed tools deal with concepts?**
Four of them do, counting concept schemes. `create_concept` and `delete_concept` are named for concepts, and `create_concept_scheme` and `delete_concept_scheme` are named for concept schemes.

**How do the dashboard and the tool list relate?**
The tool list names operations, and the Admin Dashboard is where their permissions are set. A space administrator who wants to check or change whether `delete_environment` or `delete_concept_scheme` is permitted would do so in that dashboard.